# Reference card: headline changes on Claude Sonnet 5.6, by starting model

Find the model that your Messages API code calls today and read across. The third column lists the main request patterns that begin returning errors after the move.

| Starting model | Thinking | Returns errors | Price per token on Claude Sonnet 5.6 | Tokens for the same text |
| --- | --- | --- | --- | --- |
| Claude Sonnet 5.5 | Can't be disabled | Edits to earlier turns (by default) | Same | |
| Claude Sonnet 5 | Can't be disabled | Forced tool use, edits to earlier turns | Same input and output prices | |
| Claude Haiku 5.5 | Can't be disabled | Forced tool use, edits to earlier turns | Higher | |
| Claude Sonnet 4.6 | Always on | Thinking budgets, sampling parameters, forced tool use | Lower | About 30 percent more |
| Claude Sonnet 4.5, Claude Sonnet 4 | Always on | Thinking budgets, sampling parameters, prefill, forced tool use | Lower | About 30 percent more |
| Claude Haiku 4.5 | Always on | Thinking budgets, sampling parameters, prefill, forced tool use | Higher | About 30 percent more |

**Reading the terms.** "Always on" includes requests that don't ask for thinking. Forced tool use means a tool choice of `any` or `tool`, where Claude Sonnet 5.6 accepts `auto` or `none`. An edit to an earlier turn is a change to content that precedes thinking blocks being sent back, and that content has to stay unchanged.

**Reading the last two columns together.** For the 4-series Sonnet models, the rate falls while the token count rises, so a cost estimate needs both figures. For Claude Haiku 4.5, both move upward.

The rows highlight what is new from each starting point. The request rules of Claude Sonnet 5.6 hold for every request, whichever model the code came from.